# Questions and Answers: The Cloudinary Plugin for Claude

**What can the plugin's transformations skill handle?**
It supports resize and crop modes, optimization of format and quality, video trimming, overlays, and more. Effects are supported too, with background removal and generative fill as the named examples. One sample request in the plugin's marketplace listing asks for an effect of this kind: "Remove the background from my hero image and replace it with a gradient".

**Can the plugin look up Cloudinary's documentation?**
Yes. A documentation skill included in the plugin fetches live Cloudinary docs. The listing claims that, as a result, responses are "always accurate and backed by official references." Its sample documentation request is "Show me the Cloudinary docs for video transcoding options".

**How does a Cloudinary account get connected?**
Once the plugin is installed, the user authorizes via OAuth, and that connects the Cloudinary account.

**Does OAuth cover everything?**
No. The server for Mediaflows, Cloudinary's automated media workflows, needs an API key that is set up manually.

**What does a Mediaflows request look like?**
The listing's example asks Claude to automate optimization at upload time: "Set up a Mediaflow to auto-optimize images on upload". Anyone planning a request like this should note that the Mediaflows server is the one requiring manual API key setup.